**The `mcpdo` error envelope**

When `mcpdo` fails, it writes a single-line JSON error envelope to stderr. The envelope is the same one used by the one-shot MCP Inspector CLI, `mcp-inspector --cli`, and the exit codes and `code` names match as well. `mcpdo` is the experimental client in the `@modelcontextprotocol/inspector` package that connects once and runs many commands over a named connection, whereas the one-shot CLI connects, runs one `--method` and disconnects.